On a borrowed machine without Deno, Aisha runs the ecosystem tests of the Anthropic SDK for TypeScript and notices that one sample project was skipped. She wants to know why.

Two fields in a project's `project.json` can cause a skip. The first, `requires`, lists binaries that must be on `PATH`:

```json
"requires": ["deno"]
```

If one of them is missing, the project is skipped, unless it was named on the command line. A full `pnpm test:ecosystem` run on Aisha's machine therefore passes over a project that needs `deno`, while naming that project explicitly prevents the skip. The second field, the optional `minNodeVersion`, causes the project to be skipped on older Node versions.